"High-Value Use Cases" is a list of four items in the Zoom plugin's Contact Center Integration guide. It names an agent notes app keyed by engagement, CRM integration with Smart Embed events, campaign-driven routing to chat/video channels, and a native app rejoin flow for dropped video sessions. All four concern Zoom Contact Center, and the high-value label is the assessment of the partner-built Zoom plugin for Claude.